**What attribute schema do Claude's OTel spans follow?**

*I've instrumented plenty of services and want to know whether these will show up as recognizable LLM calls or as opaque spans.*

They follow the OpenTelemetry GenAI semantic conventions. A span is one step in a trace, such as a model request or a tool use, and both the Claude API and the Anthropic SDK draw their span attributes from those conventions. The practical result depends on your backend: an observability platform that supports the GenAI conventions can recognize the spans with no extra setup on your part. That recognition is conditional on convention support, so check that your platform has it. The conventions are published at https://github.com/open-telemetry/semantic-conventions-genai.